**Q: I maintain several repositories for our organization and we're rolling out the Claude Code Action. What practices are recommended for managing the keys it authenticates with?**

The setup guide for anthropics/claude-code-action recommends four things to do among its authentication best practices:

- Always reference the credential through a secret in workflows, using `${{ secrets.ANTHROPIC_API_KEY }}` for an Anthropic API key or `${{ secrets.CLAUDE_CODE_OAUTH_TOKEN }}` for a Claude Code OAuth token.
- Never commit API keys or tokens to version control.
- Rotate API keys and tokens regularly.
- Use environment secrets for organization-wide access.

The last item is the one that speaks directly to a rollout across an organization. The advice on version control and rotation covers both API keys and tokens.